A measured profile, built from Claude Platform's Usage and Cost Analytics API, settles four questions without estimation. It gives the real cache hit rate, read as `cache_read_input_tokens` against uncached input. It shows how much traffic already runs on the batch tier. It shows the balance of input to output, and it shows where spend concentrates by model, key and workspace. A Claude Enterprise organization cannot split by API key, workspace or service tier, so the batch-share, per-key and per-workspace answers are not available to it.